# Four Misconceptions About Programmatic Tool Calling

Programmatic tool calling is a Claude API capability in which Claude writes one script that makes several tool calls, instead of issuing the calls one at a time.

**"Standard tool use only costs one call's worth of overhead."** In standard tool use, every call is its own round trip. Claude calls a tool, the result enters Claude's context, Claude reasons about it, and only then does the next call go out. A chain of calls accumulates latency and tokens at every link, and most of that intermediate data is never needed again. Composing the calls into a script is the remedy.

**"The script runs inside my application."** It runs in the code execution container. When the script reaches a tool invocation, the container pauses, the call executes, and the result is delivered to the running code, which then continues.

**"Claude still reads every result."** It does not. Suppose the script queries stock levels for sixty warehouses and keeps the three that are below a threshold. The sixty results go to the script, which filters them with ordinary control flow such as a loop and a condition. Claude receives only the final output: the three warehouses.

**"It only matters when there are many calls."** Chaining many calls is one of two situations that call for it. The other is size: when intermediate results are large and should be filtered before they reach the context window, programmatic tool calling fits even if the chain is short. A script that fetches two long inventory exports and returns the rows that differ is an example of the second case.